# Reference: what Claude Desktop v6.6395.0 removed, and what to do instead

Release v6.6395.0 of Claude Desktop (2026-11-17) took away a setting, a tool, a background behavior, a set of limits and an old tool name.

**Transcript text size setting**
Area: the app in general.
Result: all transcripts read at a single size.
Instead: use zoom to enlarge them.

**Ghostscript**
Area: Cowork.
Result: Claude lost the ability to convert or render `.eps` and `.ps` files. It also can't run `gs`, `ps2pdf` or `pdf2ps`, so shrinking a PDF with those commands is no longer possible in Cowork.

**Background updates of the base branch**
Area: worktree sessions in Code.
Result: these sessions stopped updating your local base branch, and your checkout's files with it, in the background.
Instead: run `git pull` when you want that branch updated.

**The 100 MB export limits**
Area: third-party deployments, in an export (`claudeAiImport.exportEnabled`).
Result: the 100 MB limits on project files, attached files and output files were lifted. An export can carry as much as 20 GB of files, which is the most that an import accepts. One unreadable file or sub-folder no longer causes all of a project's files to be left out.

**The tool name `ProposeGoal`**
Area: third-party deployments, in `builtinToolPolicy` and `disabledBuiltinTools`.
Result: both keys moved to the name `SetGoal`. Existing entries that say `ProposeGoal` are still accepted, so they don't have to be edited.
Instead: write `SetGoal` in new entries.